Some admins have to click **Accept** on data retention terms after clicking **Save** while permanently attaching a customer-managed encryption key (CMEK) to a Claude Platform workspace. The same admins see the **Encryption key** setting on the Claude Console's Data retention page only after they select the workspace and choose **Standard data retention**. Both requirements apply to organizations with legacy zero data retention, known as Legacy ZDR.